A store founder preparing a board update sees two sales totals, one larger than the other, and does not know which to call revenue. The glossary in the example skill from `data-context-extractor`, part of the `data` plugin in Anthropic's repository anthropics/knowledge-work-plugins, shows how a company can settle this in writing. The definitions belong to ShopCo, the example's fictional e-commerce company, and appear in its Business Terminology table.

GMV stands for Gross Merchandise Value. It is total order value before returns and discounts, and its note reads "Use for top-line reporting". NMV stands for Net Merchandise Value. It is GMV minus returns and discounts, and its note reads "Use for actual revenue". Under ShopCo's definitions, the total before deductions is the headline figure, and the total after deductions is the one to report as revenue.